An elevator-maintenance company summarizes technician logs with Claude, and its infrastructure is applied from a CI runner that other departments also use. To get moving, an engineer lists two shortcuts: leave an organization admin credential on that runner permanently, or paste a token into the Anthropic provider block.

Both leak. In a Terraform configuration, provisioners, external data sources, and other providers can all read credentials from the environment, so a long-lived organization admin credential should stay off a shared runner. Text written in the Anthropic provider block is carried into plan files, so keys and tokens stay out of it too.

For pipelines on the Claude API, the Anthropic Terraform provider's intended route is Workload Identity Federation: the job saves its identity token to a file and points `ANTHROPIC_PROFILE` at a federation profile.